**All my Workload Identity Federation variables are set in CI, yet the Anthropic SDK seems to be authenticating with an API key. I assumed federation would take priority.**

It's the other way around. When `ANTHROPIC_API_KEY` or `ANTHROPIC_AUTH_TOKEN` is set, that variable wins precedence, and the SDK authenticates with it instead of federating, which means exchanging your identity provider's JWT for a short-lived Anthropic token. Having `ANTHROPIC_FEDERATION_RULE_ID` and the other federation variables present doesn't override it.

Look through the CI job's environment for either variable and remove it:

```bash
unset ANTHROPIC_API_KEY
unset ANTHROPIC_AUTH_TOKEN
```

Use `unset` rather than assigning an empty string, because an empty value can still win its precedence slot.